**Will the platform halt my agent automatically if it loses the MCP server it depends on? An invoicing agent without its billing tools is useless to us.**

Claude Managed Agents (beta) leaves that call to you. When a Model Context Protocol (MCP) server is unreachable or authentication fails, the session emits `session.error` and remains usable. Your application then picks a response. It can block further interaction, which suits an invoicing agent that can't work without billing tools. It can trigger a credential rotation, a natural fit for `mcp_authentication_failed_error`. Or it can let the session proceed without that server's tools, reasonable when the server is optional. The event's `mcp_server_name` tells you which server failed, so the choice can differ per server.